**Review modes in the Optibot Code Review plugin**

*Q: I've used a few review tools over the years, and I'm assuming Optibot's Claude Code plugin only looks at branch comparisons, so I'd have to commit first. Correct?*

No, committing first isn't required. Branch comparison is one of three review modes that the Optibot Code Review plugin for Claude Code supports:

1. **Uncommitted local changes.** Optibot reviews edits that have not been committed yet.
2. **Branch comparison.** Optibot compares your working branch against a base branch, meaning the branch used as the reference point, such as `main`.
3. **Standalone files.** Optibot analyzes a diff or patch file, which is a file that records a set of code changes.

For work you haven't committed, the first of these modes is the one that applies.